An IT administrator, Helen, gives each engineer a token for the company's request gateway, which expects it as a bearer credential. One engineer, trying to be thorough, typed the word "Bearer" in front of the token when configuring Claude Code, and asked Helen whether that was right.

It wasn't needed. The Claude Code environment variable `ANTHROPIC_AUTH_TOKEN` sets a custom value for the `Authorization` header, and Claude Code puts the prefix `Bearer ` in front of whatever value is set. The variable should hold the token alone:

```bash
export ANTHROPIC_AUTH_TOKEN="your-gateway-token"
claude
```

With this setting, the header value becomes `Bearer your-gateway-token`. Helen reminds the team that this variable differs from `ANTHROPIC_API_KEY`, which travels in the `X-Api-Key` header. Because Claude Code reads shell variables at startup, the engineer relaunches `claude` after correcting the value.